**Why an uninstalled plugin's files are still on disk**

Finding a Claude Code plugin's files after running `claude plugin uninstall` is expected. Claude Code leaves cached copies for a minimum of 14 days, and a background sweep deletes them after that. If the plugin you removed was your last one, the leftover directories persist until another plugin is installed. Anyone who distrusts the plugin and wants its files gone now can delete them by hand; the directory to remove is `~/.claude/plugins/cache/<marketplace>/<plugin>/`.